**Passing captured MCP handshake results at initialization**

MCP handshake results captured from a TypeScript Agent SDK application's in-process SDK MCP servers can travel in the `initialize` control request, under the name `sdkMcpServerManifests`. Whether the Claude Code CLI accepts them is announced in the `capabilities` array of `SDKSystemMessage`, the init message. From v2.1.286 on, Claude Code lists this behavior there as `sdk_mcp_manifests`.

```typescript
import { query } from "@anthropic-ai/claude-agent-sdk";

for await (const message of query({ prompt: "Hello" })) {
  if (message.type === "system" && message.subtype === "init") {
    console.log(message.capabilities?.includes("sdk_mcp_manifests"));
  }
}
```